How does a contractor show a ski-resort ticketing client that a newly scheduled log forwarder neither loses nor repeats events? The forwarder sends Security posture activities (`org_security_control_attestation_updated`) from Claude Platform's Compliance API Activity Feed to the client's SIEM, its security information and event management system. On each run, its loop re-reads the last 4 hours of `GET /v1/compliance/activities`.

The test needs one real event and has three steps:

1. Have someone attest to a security control, meaning record a statement about one recommended setting or practice.
2. Run the loop until it stores the new activity. An empty `data` array at first is valid, and these activities can become queryable later than the usual 1-minute indexing lag.
3. Run the loop again and confirm that the activity is not stored a second time.

The last step exercises deduplication on `id`, which is required because consecutive runs overlap.